A request for a new connector goes through the company's standard change management process and is weighed against an allowlist of approved connectors. Every quarter, a curation review archives skills that have gone stale and turns high-value workflows into official plugins. At each stage of rollout, data policies and audit cadences get another look. These are the ongoing governance practices Anthropic recommends for Claude Cowork, where admins must plan for manual processes outside the product as well as for built-in settings.